**Related signals merged into one item**

When a falling dashboard metric and a Slack thread concern the same issue, Claude can report them together as one entry. The same goes for a Slack mention that relates to a Notion task. This merging happens where the connection is relevant, and the resulting items are arranged by priority in a structured layout. That is the form of a daily briefing produced in Cowork, Claude's workspace for tools connected through connectors and Claude in Chrome.